# A letter to a new Claude organization owner about project tags

Welcome. Our engineers automate project tags with the beta Claude Admin API (beta header `ce-project-tags-2026-10-09`), but several jobs can't be scripted and now fall to you.

First, what the API does with tag keys, the named categories that projects get values for. Under `https://api.anthropic.com/v1/organizations/apps`, it lists keys with `GET /project_tag_keys` and fetches one with `GET /project_tag_keys/{project_tag_key_id}`. On `/project_tag_keys/{project_tag_key_id}/values`, a `GET` lists a key's values and a `POST` adds one. The Admin API creates neither tag keys nor projects.

You do the following on the tags page, https://claude.ai/admin-settings/tags:

* **Archive or restore** a tag key, or a value on a key's list. Projects hold on to their existing tags when you archive, and the API still returns those tags.
* **Switch a key** between **Predefined values only** and **Any value**. You may do this at any time, which is why our code never stores `allow_any_value` from one run to the next. A key that you switch to any value keeps its list, although the API no longer returns it, and values that are archived on the list remain refused.
* **Require a key** on newly created projects.
* **Allow a key on chats and sessions**, or require it on new ones.

Please tell the engineers whenever you make a key required on new projects, because the API gives them no way to see which keys are. It matters: an Admin API key with the project tag scopes is able to remove a required key's value from a project, while people working in claude.ai can change that value but can't remove it.